**I did months of work in the old Claude Science app. Is there any way to get it into Claude now that the app is gone?**

Yes. Anyone who used the Claude Science desktop app before can go to claude.ai/move-claude-science to add a copy of their app work to Claude. The same page is where you get answers about moving. One condition applies on Team and Enterprise plans: an admin may need to allow it first, so check with your admin if you're on one of those plans. The desktop app in question is the closed standalone app that ran on a computer or a Linux server, and the current Claude Science is used in chats in Claude on web, desktop, and mobile.